A 400 `invalid_request_error` follows when a Claude Fable 5.2 or Claude Mythos 5.2 executor is paired with a Claude Fable 5.1 advisor, a Claude Mythos 5.1 advisor, or any other advisor outside the two 5.2 models. The beta advisor tool demands an advisor whose capability matches or exceeds the executor's. Avoid the error by editing the advisor tool definition in the very change that upgrades the executor, and apply it to new conversations. The field to edit is `model`, set to one of the two 5.2 IDs, `claude-fable-5-2` or:

```json
{"model": "claude-mythos-5-2"}
```